Nicole Maffeo, co-founder of Gambit Robotics, described the tone of Claude's responses in the company's kitchen device. In Anthropic's case study she said they feel like "a calm, competent sous-chef next to you, not a robotic checklist or a verbose explainer." She added, "That trust and clarity are critical when AI is guiding people in a physical environment."